**Test plan: skill-level calls in a homegrown Skills API client**

*Scope.* Our client library wraps the Claude Platform Skills API over HTTP. This plan covers the four functions that work on skills. The four functions for skill versions have their own plan. Each test replaces the network layer with a recorder and checks the method and path that the function produced.

*Method check.* The whole API has eight operations and uses three methods. The two create operations send `POST`, the four list and get operations send `GET`, and the two delete operations send `DELETE`. A shared assertion fails any test whose recorded method is not one of these three.

*Cases.*

| Case | Operation | Expected method | Expected path |
|---|---|---|---|
| A | Create Skill | `POST` | `/v1/skills` |
| B | List Skills | `GET` | `/v1/skills` |
| C | Get Skill | `GET` | `/v1/skills/skill_abc123` |
| D | Delete Skill | `DELETE` | `/v1/skills/skill_abc123` |

*Why the cases come in pairs.* Cases A and B share the collection path, where `POST` creates a skill and `GET` lists skills. Cases C and D share the single-skill path, `/v1/skills/{id}`, where `GET` fetches the skill named by the ID and `DELETE` removes it. Within a pair only the method differs, so a test that checked the path alone would pass if fetch and delete were swapped. Every case therefore asserts both values.

*Input guard.* Our functions for C and D must reject an empty ID before building a request, because `/v1/skills/{id}` addresses one skill by its ID.